# Questions and answers: compaction boundaries and preserved thinking

**Where can I use compaction with preserved thinking?**
It is a beta feature, enabled by the `compact-2026-09-04` header, on Microsoft Foundry, Claude Models on Google Cloud (Google managed), Claude Platform on AWS, Amazon Bedrock and the Claude API. Compaction has the API summarize earlier messages into a compaction block, and preserved thinking means the model checks earlier thinking blocks against the conversation that produced them.

**Which models are supported?**
There are nine: claude-haiku-5-5, claude-sonnet-5-5, claude-sonnet-5-6, claude-opus-5-5, claude-opus-5-6, claude-mythos-5-1, claude-mythos-5-2, claude-fable-5-1 and claude-fable-5-2.

**Do the kept-thinking rules apply to my application?**
They apply only if you return thinking blocks to a model with preserved thinking and retain turns after a compaction block, your own summary or a cut.

**Why does the role of the first kept message matter?**
If it shares a role with the last summarized message, or if it is a mid-conversation `role: "system"` message, the API merges it into that last summarized message. The conditions for keeping thinking valid are then not met.

**Is there a simple way to choose the boundary?**
Take the `messages` from a request you have already sent and compact exactly those. What remains begins with Claude's reply to that request.

**Can a conversation be compacted more than once?**
Yes. The newer block absorbs the previous summary plus all messages after it in the compaction request. Whatever you withhold from that request follows the new block as its kept turns.